After two meal-kit companies merge, an engineer copies the smaller company's saved customer chats into the larger company's system. The chats were produced on Claude Fable 5.2. She intends to resume them with the larger company's credentials, so that the assistant picks up where it stopped.

The saved chats include `thinking` blocks, the parts of a response that carry the model's reasoning. The account that sends them back matters: the Claude API drops Claude Fable 5.2 thinking blocks that another account produced. A chat resumed through an unrelated account therefore continues without its earlier reasoning.

To keep that reasoning, each stored conversation should be replayed through the account that produced it, or through an account linked to that one. In practice, the engineer records the originating account next to each saved chat and routes the replay accordingly. The same rule holds for Claude Mythos 5.2 thinking blocks.